Claude Managed Agents tools carry beta status on three platforms: the Claude API, Amazon Bedrock and Claude Platform on AWS. Their beta header is `managed-agents-2026-04-01`. Amazon Bedrock comes with one gap, because the web fetch tool (`web_fetch`) and the web search tool (`web_search`) are not available there. A Bedrock agent that needs web search can use AWS's Web Search Tool, reached through Amazon Bedrock AgentCore Gateway.